Berth assignments at a marina live on an office machine behind the harbor's firewall. So far the developer has pasted them into prompts by hand, and she has not yet decided whether the assistant will be her own request code or an agent set up in the Claude Console.

MCP tunnels on Claude Platform serve both designs. A tunnel connects a workspace to private Model Context Protocol (MCP) servers over outbound-only connections. On the Claude API it works from the Messages API and from Claude Managed Agents, each in research preview and each covering all models.

With the Messages API, she passes `<subdomain>.<your-tunnel-domain>` as the URL host in `mcp_servers` and sends a beta header such as `mcp-client-2025-11-20`. With Managed Agents, she selects the tunnel under **MCP servers** when creating an agent. Access must be requested, there is no uptime commitment, and Console-created tunnels are not available as claude.ai connectors.